**Q: Honestly, why bother shipping prompts with an MCP server? My users can already type "convert report.pdf to markdown" and Claude handles it.**

They can, and a request like that gets decent results. The case for adding prompts to an MCP (Model Context Protocol) server rests on output quality. A prompt there is a pre-built instruction set that the server's authors have engineered for one job, such as document formatting, and tested thoroughly. Someone who uses that specialized prompt will probably get much better output than someone who types a quick one-line request. Your users could accomplish the task without your prompt, so its value is the better result that comes from your design and testing work.